403 Forbidden is what a Claude Compliance API endpoint returns to a Console Admin API key (`sk-ant-admin01-...`) when the endpoint needs a scope that this key type does not get. Such a key can reach the Activity Feed, and Safety Cases and Safety Notices, provided it was created while the Compliance API was on or the Safety Cases API was available, respectively. Any endpoint requiring another scope responds with this status.